**Q: I didn't send `metadata` or `scope` when creating an environment. Will those fields just be missing from the response?**

In the example response for the Claude API's beta Create Environment endpoint (`POST /v1/environments`), both are present even though the request set neither. This excerpt shows them along with the timestamps:

```json
{
  "archived_at": null,
  "created_at": "2026-03-15T10:00:00Z",
  "updated_at": "2026-03-15T10:00:00Z",
  "metadata": {},
  "scope": "organization"
}
```

`metadata` came back as an empty object, and `scope` as `"organization"`, meaning visible to all accounts. An unspecified `scope` defaults based on organization type, and API organizations support only `"organization"`; `"account"` is rejected for them. The new environment also had `archived_at` set to `null`, since it was not archived, and identical `created_at` and `updated_at` values.